Skill and plugin scanning, the check for malicious skills and plugins on Claude Enterprise plans, applies across the whole organization once it is turned on in organization settings. Organizations that use custom roles can define more closely who it applies to. When creating or editing a custom role, turn on the **Skill and plugin security scanning** capability for roles that should have access to skill scanning.